An architecture firm is dropping a rendering service, and Elena, who manages its software, wants Claude Tag to stop sending the stored login. She asks how quickly that happens and whether the secret itself stops working.

She uses Delete Bundle Credential in Anthropic's beta organization API, which removes a credential from a Bundle, a Claude Tag configuration:

```
DELETE /v1/organizations/claude_tag/bundles/{bundle_id}/credentials/{credential_id}
```

The call deletes the credential and the access to hosts that it gave. Claude Tag stops sending it within about a minute. The deletion does not revoke the secret at the service, so if Elena wants the secret invalidated she has to do that at the rendering service itself. She confirms the `credential_id` before sending, because a deletion cannot be undone.